Whether a longer-lived prompt cache pays for itself depends on how long the commands in a workload run. For Claude Opus 5.6 tasks with long commands, during which the default 5-minute cache can expire, Anthropic measured a cost reduction of about 20–25 percent after extending the duration. The offsetting factor is a higher price for each cache write. Developers weigh the two against their own workload when deciding whether to use the 1-hour cache.